**Manual mode for edits when using Claude Code in JetBrains IDEs**

Manual mode is the permission mode to consider for edits when Claude Code runs in a JetBrains IDE. The reason is that `acceptEdits` mode and auto mode both approve most edits inside your working directory without asking, with protected paths as the exception. Two further precautions go with it: take extra care that Claude is used only with trusted prompts, and stay aware of which files Claude Code has access to modify.